**Defense.com Threat Analysis: An Overview**

Defense.com Threat Analysis is a plugin, an add-on that connects Claude to an outside service, and it appears in the Claude marketplace. The service in this case is the user's own Defense.com portal. Once the two are connected, a person can use Claude to view and query three kinds of information held in the portal: open threats, security issues and remediation status, meaning how far the work of fixing a problem has come.

Queries can be narrowed along four dimensions. A user can filter by risk level, by source type, by assignee or by keyword. Source type concerns where a threat or finding came from, and assignee concerns the person it has been given to.

Source type gets special treatment. An alias is an alternative name for the same thing, and the marketplace listing states that the plugin supports 200+ source type aliases. Their purpose is to allow natural language queries. The listing gives two examples, "show me pentest findings" and "get m365 threats", and in each the user names a source in everyday shorthand.

Querying is only part of what Defense.com Threat Analysis covers. The plugin also includes interactive security training sessions, and four of its tools are named for them: `start_training_session`, `submit_training_answer`, `get_training_hint` and `get_training_session_status`. The names describe the parts of a session, which are starting it, submitting an answer, getting a hint and checking its status.